**Q: I'm prototyping with the Zoom Video SDK UI Toolkit. I assume it's fine to sign the session token in the browser and skip building a backend?**

No. The `ui-toolkit/web` skill in the partner-built Zoom plugin (anthropics/knowledge-work-plugins repository) marks server-side generation as required: JWT tokens must be created on your server, and the Video SDK secret must never be exposed client-side. The JWT is the signed token that the toolkit receives as `videoSDKJWT` when it joins a session, and signing it uses that secret.

The skill's own example follows this rule. A Next.js API route reads `ZOOM_VIDEO_SDK_KEY` and `ZOOM_VIDEO_SDK_SECRET` from environment variables, signs the token, and returns only the resulting signature to the caller.